A PHP storefront selling handmade ceramics needs product descriptions drafted by Claude Opus 4.6. The developer's AWS settings already live in the server's environment, and he wants maximum availability now with the option of US routing later.

Anthropic's PHP SDK covers this on Amazon Bedrock's `bedrock-runtime` endpoint. After `use Anthropic\Bedrock;`, the call `Bedrock\Client::fromEnvironment()` creates the client, and `messages->create` takes named arguments:

```php
<?php

use Anthropic\Bedrock;

$client = Bedrock\Client::fromEnvironment();

$message = $client->messages->create(
    maxTokens: 256,
    messages: [
        ['role' => 'user', 'content' => 'Hello, world']
    ],
    model: 'global.anthropic.claude-opus-4-6-v1',
);
```

The `global.` prefix uses the global endpoint, which routes dynamically to regions with capacity. For the US regional endpoint (CRIS), he passes `'us.anthropic.claude-opus-4-6-v1'` as `model` and sends the request to a covered region such as `us-west-2`. His SDK version should predate the `2026-10-21` API version default, since models numbered 4.6 or lower don't support it on Bedrock.